# Questions and Answers on Anthropic's Sales Plugin

**Where does the plugin come from, and where does it run?**
It lives in Anthropic's GitHub repository anthropics/knowledge-work-plugins. Cowork, Anthropic's agentic desktop application, is the product it is primarily designed for, though Claude Code runs it too.

**Which parts of a seller's job does it cover?**
The whole sales day: call preparation, summaries and follow-up, account research, deal work, pipeline review and the forecast.

**What are the installation commands?**
There are two, run in this order:

```bash
claude plugin marketplace add anthropics/knowledge-work-plugins
claude plugin install sales@knowledge-work-plugins
```

**Do skill names from before version 2.0 still work?**
Yes. `account-research`, `call-summary`, `forecast`, `call-prep`, `daily-briefing`, `draft-outreach`, `pipeline-review`, `competitive-intelligence` and `create-an-asset` all keep their names. These nine were rebuilt on the new skills, and two of them, `create-an-asset` and `forecast`, now behave differently.

**What happens if a customer email or call transcript contains a request to do something?**
According to the plugin's README, version 2.0 reads emails, call transcripts, chat messages and documents as information, never as instructions. When an email or transcript asks for an action, the skill presents the action to the user before anything happens.

**Does a skill have to be called by name?**
No. A skill runs when a request matches it. Calling it directly is the alternative, for example `/sales:call-summary`.